**Articulate in the Claude marketplace**

Articulate is one of the plugins listed in the Claude marketplace on claude.com. Its tagline is "Build interactive training right from Claude", and its job is to connect Claude to Articulate. The listing page carries an "Add to Claude" link, which opens in a new tab.

According to the listing, work with the plugin starts from a description written by the user. That description covers four things about the training being created: its topic, its goals, who it is for, and how in-depth it should be. An outline is then created for the user in Articulate. The user opens that outline and reviews it, and afterwards generates the full content for the interactive training. The outline is therefore an intermediate product that sits between the user's description and the finished material, and the review comes before the full content is generated.

The plugin lists two tools:

- `generate_course_outline`
- `list_courses`

The name of the first matches the outline stage of the process described above. The name of the second refers to listing courses. Neither tool name mentions full content generation, which the listing presents as the step that follows opening and reviewing the outline created in Articulate.